**Q: We have a few directories that should always get a team's approval, whatever the Claude review crew concludes. Is there a way that doesn't depend on the crew?**

There is, if your repository belongs to an organization. The CI README for the pull request review crew (`pr-review-crew` in anthropics/claude-quickstarts) points out that a GitHub ruleset's "Required reviewers" rule can ask a team for approvals on paths you choose. That covers your critical areas without the crew.

This is an additional option alongside enforce mode, in which the crew's own check, `review-crew / people`, decides how many approvals each pull request needs from its risk and its proven findings. The ruleset rule is GitHub's own feature and applies to the paths you selected.